Hitting `max_tokens` does not guarantee a token to resume with. The same holds for `server_timeout` and `pause_turn`, and `model_context_window_exceeded` is also handled as a no-token case. A resumable stop looks like this:

```json
{"type": "max_tokens", "resumption": {"type": "available", "token": "Er0BCkYIBxgC..."}}
```

Any other type calls for reading `stop_reason` next. A tokenless turn can still be continued, through a separate procedure. The object shown is `stop_details`, included in every response once Resumable Messages, a Claude API beta (header `resumption-2026-10-08`), is enabled, and the value to confirm before resuming is `available`.